Thirty days of data retention is a requirement for using Claude Fable 5.2, and the same period applies to Claude Mythos 5.2. An arrangement under legacy zero data retention (Legacy ZDR) gives access to these models only when Anthropic has expressly authorized it. Anthropic classifies both Claude Fable 5.2 and Claude Mythos 5.2 as Covered Models.